**`mcp_connection_failed_error` next to `mcp_authentication_failed_error`**

`mcp_connection_failed_error` means the token endpoint was unavailable while a Claude Managed Agents session was connecting to an MCP server with a workload authorization grant (beta). Its counterpart, `mcp_authentication_failed_error`, means the grant or the token was refused. Either type is delivered in a `session.error` event. Neither stops the turn, which continues without that server's tools.